**Choosing which prompt changes to make for Claude Fable 5.2**

Prompt changes for Claude Fable 5.2 should answer behaviors that you have seen in practice. Your longest agentic tasks are the place to look: watch for early stopping, needless approval requests, silent stretches, excess delegation, and code that gets extended when you wanted restructuring. Apply the matching prompt text or advice for a single behavior, check both the result and the token cost on your own tasks, and then take the next one. This work forms the last two steps of a Claude Fable 5.2 migration.